**Reading a transcript after the client rewrites history**

What follows a mid-session history rewrite in a Compliance API local session transcript depends on the Claude Enterprise organization's retention. Normally the transcript notes the rewrite, such as context compaction, and carries on with what the client sent next. With a finite retention period and assistant messages in that new content, everything through its final assistant message is held back. Later user messages and the remainder of the session are still displayed. The rewrite is noted by one marker and the withholding by a second, both with `provenance.type` of `synthetic_marker`.